On Microsoft Foundry, the model name that the Claude Code CLI sends needs to correspond to a deployment in the Foundry resource, meaning a Claude model deployed there under a chosen name. If Claude Code sends a name that no deployment carries, requests can fail. Pointing the model at an existing deployment name or creating the absent deployment fixes it. One of the three errors that can signal this mismatch is `DeploymentNotFound`.